Quality flat or better after trimming roughly 11% of output tokens is an encouraging data point for anyone prompting Claude to write less. Its origin limits how far it can be relied on: one customer described the result from their own experience, and no benchmark measurement stands behind it. Treated as a practitioner report, it suggests that output-token prompting can leave quality intact in a Claude app, which remains something to verify by re-measuring on the app's eval.